**We split polling and session execution into separate pieces of code, and now work items fail with `the work item carried no sessions token`. What did we drop?**

Most likely the work item's `secret` (`Secret` in C# and Go), a per-session value that must reach the Claude Managed Agents (beta) self-hosted worker running the session. When it doesn't arrive, the worker logs that line and the work item fails. Go reports it as `ErrSessionMemoryNoToken`.

There are two possible causes: your code didn't forward the secret, or memory stores on self-hosted sandboxes aren't enabled for your organization. Start by forwarding it. If a worker that polls and runs sessions in a single process still logs the message, contact support.